Drivers text a parking-garage assistant whose requests contain a long rate-and-rules document, followed by a block with the live count of free spaces. The developer marked that last block for reuse, assuming everything above it would be covered. Logs show `cache_read_input_tokens` stuck at zero.

In Claude prompt caching, the block carrying `cache_control` is the breakpoint, and cache writes occur only there. Each entry is matched by a hash of the prefix up to that block. Because the space count keeps changing, the prefix hash never matches. The same happens with a timestamp, per-request context or the incoming message.

The lookback, which checks earlier positions in the prompt, does not rescue the rules document. It finds only entries that earlier requests wrote at their own breakpoints, and none was written after the document. Moving `cache_control` to the document's last block, which stays identical, fixes this.